Merchants, developers and operations teams are the groups that one Paytm listing on the Claude marketplace says it was built for. It uses the phrase "payments co-pilot" for the role Claude takes on, working directly with the person's Paytm merchant account. The listing that describes itself this way is called Paytm Payment Gateway.